After Hannes rotated the accepted keys on a data-processing server, its log began to fill with failed logins for one analyst's account. The analyst says she hasn't typed anything. She started a long job from the Claude app that morning and went to a meeting.

Claude Desktop's SSH sessions, which run Claude Code on a remote machine, can explain the pattern. While a task still runs on a machine that refuses the user's SSH key, Claude Desktop keeps trying to log in. Each try is recorded as a failed login in the SSH server's log.

Hannes can check the two conditions: whether the server now refuses the analyst's key, and whether her Claude Code task is still running there. If both hold, repeated failures from her Desktop are expected.